`CLAUDE_CODE_EFFORT_LEVEL` sets the effort level that Claude Code uses with supported models. It accepts `low`, `medium`, `high`, `xhigh`, or `max`, and which of those levels are available depends on the model. The variable wins over the `--effort` flag, the `/effort` command, and the `modelSettings` and `effortLevel` settings. It cannot exceed a `maxEffortLevel` cap, which still applies.

```bash
export CLAUDE_CODE_EFFORT_LEVEL=high
claude
```